**Building on the previous request's work in Claude's sandbox**

A multi-step job, such as cleaning data in one Claude API request and charting it in the next, needs the cleaned file to still be there. Files carry over when the second request runs in the same code execution container. Python interpreter state carries over only with programmatic tool calling on `code_execution_20260120` or later, and not on Claude Haiku 4.5. The link between requests is the `id` in the response's `container` object, supplied through the Python SDK as an argument to `client.messages.create`:

```python
container=response1.container.id
```